Kofi, a backend developer, asks Claude in Slack to look up several resources in Google Cloud. Claude groups the lookups into one combined call and gets HTTP 403: "request blocked: this credential has restrict_credential_minting set, so Google's credential-minting endpoints are refused". Kofi is puzzled, since nothing he asked for involves keys.

His organization's Google Cloud identity in Claude Tag was connected with **Block requests that mint new credentials** selected, and Claude sent a request that the block refuses. When Claude needs the request, and the request doesn't create or read credentials or change who has access, the setting can stay on. Kofi asks Claude to send it in a form that the block allows, such as separate calls instead of a batch, or REST instead of gRPC.

This route doesn't cover a call that creates or reads credentials or changes access. Such a call needs an admin to review the identity's IAM permissions first.